**Finding a file's name, format and size in a Claude API response**

A file's name, such as `document.pdf`, appears under `filename`. Its MIME type, such as `application/pdf`, appears under `mime_type`, and its size in bytes, such as 102400, under `size_bytes`. The identifier `file_011CNha8iCJcU1wXNR6q4V8w` is the `id`, the value `"file"` is the `type`, and `false` is the sample value of `downloadable`. Together with `created_at`, `expires_at` and `scope`, these make up the example 200 response of the Claude API's beta Get File Metadata endpoint, `GET /v1/files/{file_id}`.